**Questions and Answers on the Skills in Model Builder**

*What comes with the Model Builder plugin for Claude?*
Seven named items are included. One is a component called `model-builder`. The other six are skills: `dcf-model`, `lbo-model`, `3-statement-model`, `comps-analysis`, `audit-xls` and `xlsx-author`.

*Which skill suits private equity work?*
The `lbo-model` skill names it directly. LBO stands for Leveraged Buyout, and the skill should be used when completing LBO model templates in Excel, whether for a private equity transaction, for deal materials or for a presentation to an investment committee.

*Is there a skill for comparing a company with similar ones?*
Yes, `comps-analysis` builds comparable company analyses, which the plugin's listing calls "institutional-grade." These analyses contain operating metrics, valuation multiples and statistical benchmarking, and they come in Excel/spreadsheet format. Valuing a public company is among the uses listed for the skill.

*Can the plugin review a spreadsheet as well as build one?*
Review is the job of `audit-xls`. The skill audits for formula accuracy, for errors and for common mistakes, and it includes integrity checks specific to financial models, such as confirming whether the balance sheet balances.

*Does an audit have to cover the whole workbook?*
No. The scope of `audit-xls` can be narrowed to a single sheet or to a selected range of cells, or widened to take in the entire model.